Mateo, a hobbyist building a home-automation project, leaves Claude Code working on his desktop while he runs errands. He already lives in Telegram all day and would like to send a quick question from there instead of waiting until he gets home.

Claude Code Channels fits this wish. Channels let a person ask Claude something from their phone through Telegram, Discord, or iMessage while the work runs on their own machine. Mateo would use Telegram, and a friend with the same need could use Discord or iMessage.

If he would rather drive the session from the Claude mobile app, Remote Control is the option to look at. It connects the app to a Claude Code session on his computer, keeps code execution and filesystem access local, and needs that machine to stay on with Claude Code or the Desktop app running.